The MCP Apps security model, as set out in SEP-1865 (created 2025-11-21), has two parts. Sandboxing the iframe that displays a server's user interface is mandatory, and the communication between that interface and the host is auditable. MCP Apps is the Model Context Protocol extension for interactive user interfaces; SEP-1865 records its accepted design, while the current MCP specification carries the authoritative requirements.